Organization access is a requirement for several capabilities of MCP Apps, the interactive UI that MCP servers render in Claude. The side panel, entry points, app tools, and embedded websites in custom connectors aren't available in every organization, so a developer should check access before building on any of them. Testing belongs in the unified Claude experience, which combines chat and Cowork. Having that experience doesn't mean the organization has access to these capabilities.